A hospital network's developer works on a discharge-note drafting tool whose organization processes patient records. The hospital has signed a Business Associate Agreement (BAA) with Anthropic, and she assumes this clears the way for Anthropic's safeguards program.

It doesn't. On Claude Platform, accepting the terms gives access to Enterprise Frontier Safeguards (EFS, in beta) only to organizations that don't process protected health information (PHI). Having a BAA with Anthropic leaves that rule in place. The same PHI limit holds on Claude Platform on AWS and on Claude Models on Google Cloud (Anthropic managed).

Moving to one of the other platforms doesn't solve it. With a BAA, EFS is not currently available on Claude Models on Google Cloud (Google managed) or on Amazon Bedrock. The organization behind the discharge-note tool processes PHI, so accepting the terms won't give it EFS.